**Q: If `files_past_cutoff` is 0 in Claude Code's retention event, every expired file is gone, correct?**

Zero doesn't prove that. In `claude_code.retention_sweep` (Claude Code v2.1.227 or later), a failed removal of a whole directory is recorded in `error_count`, the number of errors hit while listing or deleting files, so check both attributes.

`files_past_cutoff` counts files older than the retention period that the sweep couldn't delete, for example because of a permission error or because the file was held open. It also includes every stale folder found under `skills/synced/` or `plugins/synced/`, regardless of whether the sweep moved that folder to the trash. Setting those folders aside, any value above zero means files survived longer than the configured retention period.